**Q: Why doesn't the Claude Code HIPAA settings example hide the Yarn and Bun config files? People sometimes keep registry tokens in those.**

Hiding them breaks the tools. Yarn and Bun can't start when their configuration files are hidden, so the example in the anthropics/claude-code repository leaves these three unhidden as shipped:

```
~/.yarnrc
~/.yarnrc.yml
~/.bunfig.toml
```

The example's README handles tokens with two pieces of advice. Keep registry tokens in the variables that the settings hide instead of in these files. Also check your computers to confirm that no token sits in any of the three. Both belong to the edits an organization makes before deploying `settings-hipaa.json` as `managed-settings.json`.